A two-person team sells a recipe-scaling app built on the Claude API, and their backlog holds a ticket: "change storage settings before trying newer models." Their organization has standard data retention and no special arrangement, so the ticket can be closed.

Anthropic designates certain models as Covered Models, which require 30-day data retention unless the organization qualifies to use them with zero data retention. They are:

* Claude Opus 5.6
* Claude Fable 5, Claude Fable 5.1 and Claude Fable 5.2
* Claude Mythos 5, Claude Mythos 5.1 and Claude Mythos 5.2

A Claude API organization with standard data retention already meets the 30-day requirement. Extra setup concerns organizations with a zero data retention arrangement. One with legacy zero data retention (Legacy ZDR), for example, can enable 30-day retention for a workspace.